# Questions About Measuring Claude Code's Return on Investment

**Where does a team start?**
The Claude Code ROI Measurement Guide at https://github.com/anthropics/claude-code-monitoring-guide covers telemetry setup, cost analysis, productivity metrics and automated reporting. The repository includes ready-to-use Docker Compose configurations, Prometheus and OpenTelemetry setups, and templates for productivity reports integrated with tools like Linear.

**Is Claude Code already sending data to our backend?**
No. OpenTelemetry export to an organization's backend is opt-in and has to be configured explicitly, starting with the switch that enables telemetry and a choice of exporter:

```bash
export CLAUDE_CODE_ENABLE_TELEMETRY=1
export OTEL_METRICS_EXPORTER=prometheus
```

Anthropic's operational telemetry is a separate thing from this export.

**Will our code end up in the metrics?**
Raw file contents and code snippets are left out of metrics and events by default. Events can include them after someone sets a variable such as `OTEL_LOG_TOOL_DETAILS` or `OTEL_LOG_RAW_API_BODIES`. Trace spans are a separate data path, where tool content is also off by default and `OTEL_LOG_TOOL_CONTENT` is the flag to review.

**What labels describe the exporting environment?**
Metrics and events come with resource attributes: `service.name`, `service.version`, `os.type` (values such as `linux`, `darwin` and `windows`), `os.version` and `host.arch` (values such as `amd64` and `arm64`). `wsl.version` is present only when Claude Code runs on Windows Subsystem for Linux. The meter is named `com.anthropic.claude_code`.

**Can a report identify individual machines?**
Not by default, because `host.name` and `host.id`, the machine's name and ID, are off. `OTEL_RESOURCE_INCLUDE_HOST=1` includes them. A host name often contains a person's name and `host.id` is a lasting identifier, so an administrator who sets the variable in managed settings should tell the machines' users, since Claude Code shows them no notice.